Before sending Claude to investigate, say, the history of a shipping standard, decide what a good answer must contain and put that in the prompt. Ask as well that information be confirmed in more than one source. If the job is complex and the material extensive, have Claude develop rival hypotheses and work in a structured way, which supports methodical coverage and iterative critique of what it finds. Anthropic recommends these steps (success criteria, source verification and a structured approach) for research and information gathering with Claude's latest models, including Claude 4.6 and later.